**How to study an API's documentation with Claude before writing integration code**

Anthropic's article "How to integrate APIs seamlessly" (October 27, 2025) recommends analyzing a vendor's API documentation before deployment. The steps below apply that advice to rate limits and authentication.

1. **Give Claude the documentation.** Paste the API documentation into Claude.ai, Anthropic's web interface for Claude.

2. **Find the rate limit rules.** A rate limit caps how many requests a client may send. Three details matter: the threshold, the counting method (per user, per IP or per API key) and the reset window, which is the period after which the count starts over. Finding these before deployment avoids learning them by trial and error through production failures.

3. **Ask how to stay within the limits.** The article says AI tools like Claude can analyze the specification and suggest appropriate backoff strategies, request queuing patterns and circuit breaker implementations based on that API's requirements. Backoff means waiting before a retry, queuing holds requests until they can be sent, and a circuit breaker stops calls to a failing service.

4. **Ask specific questions about authentication.** Claude breaks down OAuth2 flows, token refresh cycles and header requirements in plain language, according to the article. One of its sample questions is "Why might OAuth tokens expire during multi-step checkout flows?"

5. **Collect the implementation guidance.** The article says the answers give concrete guidance for handling token expiration, refresh logic and credential rotation, so the developer does not have to parse through pages of vendor documentation.